A market-research tool generates reports through the Claude API, and its eval shows the more thorough prompt failing oddly often. The logs reveal why: the scoring script throws an exception on very long reports, and a catch-all handler writes a zero.

Claude Platform's eval guidance sets two requirements for this. First, the grader, which is the code or judge model that scores an output, must handle large outputs. It must not truncate, time out or crash on the longest output a model might produce. Second, a grader crash is recorded as `status: error`, never as a model failure.

The developer should run the grader on a report of the greatest length the model might write and fix whatever breaks or cuts it short. The handler should also change so that a crashed grading produces `status: error` for that case in place of the zero.